While checking a pasted secret, the administrator of a regional library network finds neither a banner nor anything called a Beta token on the page for Claude's early link to the catalog server. There is only a **Tunnel token**.

This is how claude.ai shows a research preview MCP tunnel when the organization doesn't have access to MCP tunnels. The administrator picks the leak response by testing what the page allows:

- If the token's value can be shown, follow the steps for "This is a beta tunnel": revoke the Tunnels API keys, remove the connectors, archive the tunnel permanently, and notify the Anthropic account team.
- If the token can only be rotated, follow the **Beta token** steps, where an Owner rotates the exposed token, which disconnects the tunnel clients using it, and contacts the account team.